**Working out when refreshing will stop being possible**

An app that exchanged its authorization code ten months ago and refreshed this morning has not earned another year. In Claude Platform OAuth (beta), the limit of up to 1 year runs from the code exchange, however often the app refreshes. Counting months is only an estimate, though. If the token response reports the remaining seconds, that figure outranks the documented lifetime, and it is found in `refresh_token_expires_in` for the refresh token and `expires_in` for the access token.